**Q: Okay, I have the spreadsheet of unnamed addresses from the TRES export skill. How do I turn it into actual contacts in TRES?**

Work in the "Contacts" tab of the workbook that `tres-export-3rd-party-contacts` produced. Fill in the Contact Name column for each address you recognize. You can also add a Contact Tag, which is optional; examples include `Exchange`, `Vendor` and `Treasury`. When the labeling is done, use the contacts import skill to upload that sheet back into TRES. The export skill, part of the TRES Finance plugin for Claude Code, extracts, deduplicates and enriches the addresses, while uploading is the job of the separate import skill.